A support engineer is debugging why Claude Code can't reach one of her team's tool servers. The server's address includes an access token, and she wonders whether it will show up in the debug log she is about to paste into the team chat.

The server is an MCP server, a source of tools that Claude Code connects to. Claude Code 2.1.257 improved MCP connection and OAuth debug and error logs so that credentials carried in a server's URL or request headers are redacted.

The same release tightened another connection. Sign-in and token refresh requests to the Claude apps gateway now verify the gateway's pinned TLS certificate, the specific certificate it is expected to present. The managed settings fetch already did this check, and these requests now do it too.